**Can a second workspace use the KMS key that was set up for Claude?**

Suppose an Anthropic organization has a production workspace and a staging workspace, and its AWS KMS customer-managed encryption key (CMEK) still has the policy written during setup. Both workspaces are allowed to use that key, and so is every other workspace in the organization. This broad access comes from the original setup key policy, which carries no workspace condition until someone adds one.